**Limits of `allowAllClaudeAiMcps`**

Setting `allowAllClaudeAiMcps` to `true` in Claude Code managed settings loads claude.ai connectors alongside a deployed `managed-mcp.json`, with two limits. First, `allowedMcpServers` and `deniedMcpServers` still apply to the connectors that the key loads. Second, connectors delivered to a cloud session stay suppressed when the session's host carries a `managed-mcp.json`. A self-hosted runner with that file is an example of such a host.